**Why a dot works on one value and fails on another**

Lucia, a data engineer, logs the settings of her reporting agent at startup. Her script reads `msg.result` without trouble, yet `config.budget_tokens` crashes with an error saying a dict has no such attribute.

The Python Agent SDK defines its types in two ways. Classes decorated with `@dataclass`, such as `ResultMessage`, `AgentDefinition` and `TextBlock`, are object instances at runtime and support attribute access. Classes defined with `TypedDict`, such as `ThinkingConfigEnabled`, `McpStdioServerConfig` and `SyncHookJSONOutput`, are plain dicts at runtime and need key access. Her `config` is a `ThinkingConfigEnabled`, so the fix is square brackets.

```python
# msg is a ResultMessage (dataclass)
print(msg.result)

# config is a ThinkingConfigEnabled (TypedDict)
print(config["budget_tokens"])  # not config.budget_tokens
```